Keeping a project tag value out of URLs and request logs is possible in Claude Platform usage and cost reports by not filtering on it. Request one row per tag value, then read the rows that carry the wanted value:

```text
group_by[]=tags.claude_project[cost_code]
```

This approach hides only the value, since the tag's key is still sent in the URL, and the request must fit the grouping limits. A `tags[` filter in the Usage and Cost Analytics API would put both key and value in the URL. Project tag reporting is beta (`analytics-usage-cost-2026-08-24`).